An operations analyst set up a hook that runs after a tool call and rewrites its result. In a Cowork cloud session, he expected it to reword his answers to Claude's questions and tidy up the plan. Instead, Claude works from the text as it first stood.

This is a change made in Claude Code 2.1.321. In Cowork cloud sessions, a PostToolUse hook, the kind that runs after a tool is used, can no longer replace two things: the answer to AskUserQuestion, and the plan in ExitPlanMode's result. Claude reads the originals in both cases. His hook's substitute text therefore does not reach Claude in place of them. If he wants Claude to read a different answer or plan in such a session, the original itself has to say it.